`org_user_shares_retained` is an activity type in the Claude Compliance API feed (GET `/v1/compliance/activities`), returned as an `OrgUserSharesRetained` object. It is recorded when a member left the organization or was removed from it while projects, skills, plugins or chats that the member had shared were still shared, and those shares were kept. The `user_id` field, a string, holds the tagged ID of the member who left or was removed.